The Queue tab in the lightweight CRM of Anthropic's crm-autopilot skill (Small Business plugin) is a filtered view, not a fourth data set alongside Contacts, Deals and Activity. It lists every open deal that has no next step, together with every open deal whose next-step date is in the past. The skill says of it: "This is the tab the owner actually opens."